A QA tester on a MacBook works only in Claude Desktop and never opens a terminal. Her manager asks her to confirm that the organization's newly applied HIPAA configuration has reached her app, and she can't find any sign of it in the window.

Claude Desktop has its own indicator. She should first reload the app or sign in again, then check that the title bar shows a **HIPAA configured** label. On a Mac the label is visible only with the sidebar open, so a closed sidebar may be all that's hiding it.

The HIPAA configuration is an organization setting on Claude Enterprise plans and requires Claude Desktop v2.19675.0 or later. The label check confirms local sessions only, and it gives the same result under the earlier (local mode) configuration and the unified one.